Linked billing (beta) in OpenArt is an arrangement under which Anthropic bills a customer for the Claude usage that takes place in OpenArt, the AI video agent platform powered by Claude. It carries a condition: Anthropic must bill the customer's Claude Platform organization directly. A customer who meets that condition can link the organization in OpenArt, and Anthropic then bills that customer for the Claude usage there.